**What `running` after `requires_action` does and doesn't show**

`running` after `requires_action` isn't evidence that every waiting call has an answer. In Claude Managed Agents with async tools (beta), answering the last call that waits on you causes the change, but other input can cause it sooner: an answer to just one call, an accepted message, a message from inside the session, or an update that removes a waiting call's tool. The thread can then go idle again with no response from the agent.